Auditability, compliance and output traceability are the three topics in a discussion of safety and verification in clinical contexts, centered on how physicians handle them while building with Claude Code. That discussion sits alongside live demonstrations of solutions that physicians built for clinical and administrative problems. Both are part of "Claude Code for Healthcare: How Physicians Build with AI," an on-demand webinar from Anthropic.